**Q: If I merge several leases into one Claude summary and their numbers differ, what does the result look like?**

The Claude Cookbook guide "Summarization with Claude" (August 7, 2024) shows one case. Its Python meta-summarization example concatenates three related subleases, and its code summarizes the chunks with `claude-haiku-5-5` and combines them with `claude-sonnet-5-5`. The published output gave some values as ranges: approximately 15,000-25,000 square feet of office and laboratory space, and a security deposit of $450,000-$787,500. It also listed several companies in one role. The sublessee line named both NanoSphere Solutions, Inc. and Quantum Dynamics, LLC, and the sublessor line read "Apex Innovations, Inc. (Delaware corporation) later identified as TechHub Enterprises, LLC". That is the output of this one example.